# Review notes: a proposal to fund team automation with a Claude Team seat

**Proposal under review.** An engineer on a Claude Team plan wants the company's shared production pipeline, which uses the Claude Code GitHub Actions integration and a TypeScript Claude Agent SDK service, to run on her subscription's Agent SDK credit. That credit is the monthly amount for Agent SDK usage available since June 15, 2026.

**Comment 1: The coverage claim is correct.** The GitHub Actions integration is among the things the credit pays for. So are Agent SDK projects of one's own in Python or TypeScript, the `claude -p` command (Claude Code's non-interactive mode), and third-party apps that authenticate with a Claude subscription through the Agent SDK.

**Comment 2: The amount is overstated.** The proposal lists $200 a month. On the Team plan, a Premium seat receives $100 and a Standard seat receives $20. Please correct the figure to match the seat.

**Comment 3 (blocking): Wrong funding source for this workload.** The credit is sized for one person's experiments and automation. Shared production automation should run on Claude Platform with an API key, which gives predictable pay-as-you-go billing. Move the pipeline there and keep the credit for the author's own prototypes.

**Comment 4: Remove the admin task.** The proposal asks the Team admin to hand out credits. The rollout required no immediate action from Team or Enterprise admins. Eligible users were to get an email before June 15, 2026 explaining the credit and how to claim it, and each user makes that claim personally.

**Verdict.** Changes requested.